Past conversations from one device do not appear on a second device, yet they are still present after a reinstall of the add-in or a switch between Claude add-ins. The explanation is that Claude for Excel keeps chat history locally, in the browser's IndexedDB storage, without syncing. To erase it, a user clears it from Settings whenever they like. That action affects the browser copy alone and leaves in place any messages or attached files held by Anthropic.